To check a long-running television drama for continuity errors, a developer splits the scripts into small batches, summarizes each batch, and compares the summaries. Details keep getting lost between batches.

Claude Opus 5 (`claude-opus-5`) lets far more of the material go into one request. It shipped on July 24, 2026, with a context window of 1M tokens, the context window being the amount of text the model can work with at once. On Claude Opus 5, 1M tokens is both the default and the maximum. The model can also produce up to 128k output tokens, which leaves room for a lengthy episode-by-episode list of contradictions.

If the team also works with Dreams, a research preview, Claude Opus 5 became a supported model there on August 1, 2026.